`e.api_message` and `e.request_id` are attributes of a caught Claude API error in the latest Anthropic Python SDK. The first holds the `error.message` text from the API's error response, and the second holds its `request_id`. In this handler, the branch for the monthly spend cap prints the message, and the branch for other HTTP 429 responses prints the ID:

```python
client = anthropic.Anthropic()

try:
    client.messages.create(
        model="claude-opus-5-6",
        max_tokens=1024,
        messages=[{"role": "user", "content": "Hello, Claude"}],
    )
except anthropic.EnforcedSpendLimitReachedError as e:
    print("Monthly spend cap reached:", e.api_message)
except anthropic.RateLimitError as e:
    print("Rate limited. Request ID:", e.request_id)
```